**Finding the versions of an agent in the Claude API**

To see which versions exist for a particular agent, send a GET request to that agent's `versions` path, putting the agent's identifier where `{agent_id}` appears:

```
GET /v1/agents/{agent_id}/versions
```

Because the identifier is part of the URL, each request covers one agent. The Claude API reference documents this call under its beta Agents endpoints, on the Versions page, and gives it the name List Agent Versions.